**How access to uploaded skills is controlled**

Who can reach a skill that a team has uploaded for Claude through the Claude API? The boundary is the workspace, because each uploaded custom skill is specific to one. For that reason, the inventory printed by the Claude Cookbook's custom skills notebook counts the custom skills in a workspace. In the Cookbook's security guidance, the workspace-specific nature of custom skills is given under the label Access Control.